Output from Claude Mythos 5, Claude Opus 4.7, and Claude Sonnet 4.6 was marked as AI-generated on supported platforms, as Anthropic announced on November 3, 2026. For Claude Sonnet 4.6 the mark was not guaranteed when a request moved any of `temperature`, `top_p`, or `top_k` away from its default value. The mark is Anthropic's text watermark.